**Q: I'm new to all this. I saw something called `vocal-remover` inside the Vocal Remover plugin for Claude. What kinds of requests is it meant for, and what would I actually get back?**

The `vocal-remover` component is one of two parts of the Vocal Remover plugin that MegaScenes makes for the Claude marketplace. Its description reads: "Use whenever the person asks for the vocals to be removed from a song, a karaoke or instrumental version, an a cappella, or a song split into stems." An a cappella here means the singing without instruments, and stems are the separated parts of a recording. According to the same description, the result is delivered as a finished file. The plugin's other component, Megascenes Vocal Remover, connects to megascenes.com.